**Q: Does Claude Mythos 5.2 carry a premium over Claude Fable 5.2? And is either pricier than the 5.1 models?**

Neither is the case. The two models share one price list, which is lower than their predecessors'. All figures are USD per million tokens:

| Token type | Claude Fable 5.2, Claude Mythos 5.2 | Claude Fable 5.1, Claude Mythos 5.1 |
|---|---|---|
| Input | $8 | $10 |
| Output | $40 | $50 |
| Prompt cache read | $0.20 | $0.25 |

As an example, 2 million uncached input tokens plus 500,000 output tokens cost $36 on a 5.2 model ($16 + $20), compared with $45 on a 5.1 model ($20 + $25). The cache read prices above apply to these four models specifically, since that price differs by model.